Reading or changing the plugins of a Claude Tag bundle happens at one path, `/v1/organizations/claude_tag/bundles/{bundle_id}/plugins`, which has no segment for a single plugin's ID. A `GET` reads and a `POST` changes, and in Anthropic's Rust SDK the result type of both is `BetaClaudeTagBundlePlugins`. No `create`, `list` or `delete` method exists here. The two calls are `retrieve(PluginRetrieveParams)` and `update(PluginUpdateParams)` on the beta accessor `client.beta().organization().claude_tag().bundles().plugins()`.

```rust
// params is a PluginUpdateParams
client.beta().organization().claude_tag().bundles().plugins().update(params).await
```